A bookkeeper-turned-developer builds a spreadsheet to forecast what her recipe-costing agent will spend on Claude Opus 5.6. She has heard that the Claude API inserts some text of its own into the system prompt, and she is unsure which column it belongs in: cost, capacity, or both.

The text is a short note that tells Claude Opus 5.6 its approximate writing speed. It belongs under capacity only. The note's text isn't billed, so it adds nothing to her cost forecast. It does count toward the context window, and it counts toward any task budget that the agent runs under.

She leaves the cost column alone and keeps a little headroom wherever she fills the context window or sets a task budget. The note can't be dropped to win that room back, since no request parameter turns it off.